**Test plan: history handling in a Claude API gateway**

This gateway stores conversations and forwards them to Claude models with thinking in use. Thinking is Claude's reasoning before it answers, and responses carry it in thinking blocks. A tool loop is the stretch in which Claude calls tools and the application sends back results. Each test checks what the gateway does with the blocks.

**T1. Blocks survive a tool loop.** Start a request that leads Claude to call a tool, then inspect the follow-up request. Pass: the thinking blocks were stored and are present. This test blocks release, since returning thinking blocks is mandatory in a tool loop.

**T2. Blocks survive an ordinary turn.** Send a second user message with no tool loop in progress. Pass: earlier thinking blocks are included. A failure here is logged as a warning, because outside a tool loop the practice is recommended and not required. We still want it, as models that keep earlier blocks draw on that reasoning.

**T3. Rerouting leaves blocks untouched.** Move a conversation to another model, then to another platform. Pass: every thinking block in the outgoing request is identical to the stored one. The gateway needs no filter for compatibility. When the receiving model can't read a block, the API drops it and charges nothing for it.

**T4. A turn with no thinking is accepted.** Load a conversation in which only some assistant turns have thinking. Pass: no error is raised. Under adaptive thinking, where Claude chooses per request whether to think, mixed conversations are normal. Build this fixture by hand or from stored data, because Claude Fable 5.2 at `high` effort or above thinks before almost every reply.